The founder of a documentation generator estimates the price of a long manual by adding the prompt once and the output once. The real bill for multi-request manuals comes out higher. The product uses Resumable Messages, the Claude API beta that lets one assistant turn pause and continue in a later request with a resumption token.

Each resuming request counts the earlier output of the turn as input. If a manual pauses twice, the second request counts what the first produced, and the third counts what came before it. The estimate should include that input for every resume. The API also bills each request that it serves, retries included, so the founder should set a budget for the turn and stop resuming at that limit. The Resumable Messages pricing page describes how a turn's requests are billed.